`--from-pr` opens the Claude Code session picker, filtered to the sessions linked to one specific pull request. The flag accepts a PR number, a GitHub or GitHub Enterprise PR URL, a GitLab merge request URL, or a Bitbucket pull request URL. With a number, the command is:

```bash
claude --from-pr 123
```

The link between a session and a pull request is made automatically when Claude creates the pull request.